**Q: Connected system returns no holdings. Does the rebalance review keep going anyway?**

No. The portfolio-rebalance-review skill in Anthropic's Claude for Financial Advisors plugin tells Claude to ask the advisor and stop when a connected system can't return holdings. This is a deliberate exception. Ordinarily, when a relevant system isn't connected, the skill has Claude mention it, make a one-line offer to connect one, and carry on with the best pass the connected systems allow. Among missing sources, a connected system that fails to return holdings is the one case where the review halts for the advisor's input instead of continuing.